**Q: Is there anything that nudges a silent subagent, or can it sit on its findings forever without the primary thread hearing a word?**

There is a nudge, but only one. With async tools in Claude Managed Agents (beta), a subagent can read a script's output and then wait instead of replying to the primary thread. The server can remind it once to reply, and that reminder adds a model request. Some of the silence is also by design: a subagent's final reply to the primary thread waits until the subagent's turn ends. The subagent isn't mute in the meantime, since it can send a message sooner than that final reply.